**Review resources in the Claude Platform's beta Compliance API**

The Claude Platform (platform.claude.com) documents a Compliance API in its beta API reference. A set of its endpoints shares the path prefix `/v1/compliance/review/` and covers three kinds of resource: review cases, review notices and review items.

A review case is something an organization responds to with its conclusion, and it is either open or closed. The List Review Cases endpoint gathers the cases of every organization that the calling API key can reach:

```
GET /v1/compliance/review/cases
```

By default the newest cases come first. Unless the caller sets `status`, the list mixes open and closed cases together.

A review notice is a notice from Anthropic to an organization, and it refers to cases through a `case_ids` field. List Review Notices returns Anthropic's notices to the organizations within the key's reach, again newest first by default:

```
GET /v1/compliance/review/notices
```

This list carries an extra condition: a notice appears only when the API key can read every case in that notice's `case_ids`.

A review item is a message that Anthropic flagged for the organization to review. Get Review Item fetches one by its ID and returns the message with both its request and its response:

```
GET /v1/compliance/review/items/{item_id}
```

When the flagged message was recorded with a user profile, the request must carry that profile's ID in the `anthropic-user-profile-id` header.